**Q: I'm new to the Zoom plugin for Claude and I'm setting up a macOS app with Zoom's Meeting SDK. Which environment variables does the plugin say I'll be dealing with?**

There are six. The Zoom plugin lives under `partner-built/zoom-plugin` in Anthropic's knowledge-work-plugins GitHub repository, and its macOS Meeting SDK environment variables reference names these:

- `ZOOM_SDK_KEY`
- `ZOOM_SDK_SECRET`
- `ZOOM_MEETING_NUMBER`
- `ZOOM_MEETING_PASSWORD`
- `ZOOM_ROLE`
- `ZOOM_ZAK`

The key, the secret and the role are marked as required. The other three depend on the situation: the meeting number is for joining or starting a meeting, the password is conditional, and the ZAK, a host authorization token, is for a host start.